**Why the search stops at a width of 1456 (Python)**

On Claude's standard tier, a 1920×1080 image ends at 1456×819. That size spans 52 × 30 patches of 28x28 pixels, or 1560 visual tokens, inside the 1568 budget; a width of 1457 would need 53 × 30 = 1590. Each side, rounded up to a multiple of 28, must also respect the edge limit. Anthropic's `resized_size` finds this boundary by binary search on the long edge, swapping sides first for portrait images.

```python
import math


def count_image_tokens(width: int, height: int) -> int:
    return math.ceil(width / 28) * math.ceil(height / 28)


def resized_size(
    width: int,
    height: int,
    max_edge: int = 1568,
    max_tokens: int = 1568,
) -> tuple[int, int]:
    def fits(w: int, h: int) -> bool:
        return (
            math.ceil(w / 28) * 28 <= max_edge
            and math.ceil(h / 28) * 28 <= max_edge
            and count_image_tokens(w, h) <= max_tokens
        )

    if fits(width, height):
        return (width, height)
    if height > width:
        resized_h, resized_w = resized_size(height, width, max_edge, max_tokens)
        return (resized_w, resized_h)

    aspect_ratio = width / height
    lo, hi = 1, width
    while lo + 1 < hi:
        mid = (lo + hi) // 2
        if fits(mid, max(round(mid / aspect_ratio), 1)):
            lo = mid
        else:
            hi = mid
    return (lo, max(round(lo / aspect_ratio), 1))
```